Someone who wants to search a PDF, move around in it, annotate it, fill in its forms or extract its text can find a plugin for those jobs in the Claude plugin marketplace on claude.com. All five features belong to one interactive viewer, which the marketplace entry presents as a means of reading, annotating and interacting with PDF files. The plugin that provides this viewer is called pdf-viewer.